**"Another install": shared connectors, separate evidence**

Another install of an existing Claude Enterprise MCP tunnel reuses connectors, so any server that already has one is skipped. Testing is not inherited. Keep repeating the tool call until this install's own `mcp-proxy` log has a `request completed` line with `200` or `202`. Where several clusters or hosts are involved, read each one's log and go on calling until all of them show a new line. The exception is a procedure that names the install to test.